# Tenant level and organization level in Claude for Government Config

The Config page of the Claude for Government admin portal exists at two levels and lists the same settings at both. Tenant administrators work at the tenant level, which sits above the organizations in the chain through which values are resolved. Organization owners work at the organization level. Almost every setting can be set at either one, and the differences are few.

Two settings are reserved for the tenant. **Let organizations manage their own seat tiers** and **Compliance API** are visible on both pages, but only a tenant administrator can set them, and at the organization level they are always read-only.

Visibility also differs. A tenant administrator may open the Config page of any organization and act on its behalf, whereas an organization owner sees their own organization and no other.

The ranking of directory groups, the groups an identity provider pushes over SCIM, belongs to the tenant as well. When a person is in several groups, priority determines whose settings they receive. A tenant administrator arranges that order on the Identity and access page, and organizations have no way to rearrange it.

Finally, the tenant Config page has a tool for judging a change before committing to it. After changing a setting and before saving, a tenant administrator can select **Preview impact** to see, for each organization, the value it has now and the value it would get. The preview is unavailable when a setting's values are hidden for security reasons, for example a setting that can contain authorization tokens.